**"Publish to org" button on a Claude skill**

The "Publish to org" button lets a member of a Claude Team or Enterprise organization publish a skill to the organization. It may not be visible for two reasons. The organization's Publishing setting may be turned off, or the skill may not be one that the user created. A user who created the skill and still doesn't see the button should check with the organization owner.